Saving entries in an artifact and connecting an artifact to your tools are paid features in Claude. An artifact is work Claude builds beside the chat and keeps on its own page, and connected tools are services such as your drive, calendar or team chat. Both features are included on the Pro, Max, Ultra, Team and Enterprise plans, and they are not part of what every plan, including Free, offers.